**Q: As I understand it, an agent in openshell-policy can't forge a second log event by slipping a newline into a request path. Is that correct?**

Yes. The audit collector in the openshell-policy reference (anthropics/claude-quickstarts) receives each event from the OpenShell gateway as its own gRPC message. A newline that the agent plants in a path stays inside that single event, which then fails the strict parse, so no forged event begins. Reading the sandbox supervisor's stderr line by line would not have this property. One avenue stays open: an agent can make more use of a rule it legitimately holds, and that keeps the rule alive through `shrink`, the step that removes unused grants. The design counts that as real use.